Picture an agent fixing a bug inside a Claude Managed Agents (beta) cloud sandbox. It searches files with `rg` (ripgrep) or `grep`, edits with `sed`, `awk`, `vim` or `nano`, compares and applies changes with `diff` and `patch`, builds with `make` or `cmake`, and commits with `git`. It can fetch over HTTP with `curl` or `wget`, process JSON and YAML with `jq` and `yq`, handle archives with `tar`, `zip` and `unzip`, and multiplex terminals with `tmux`. All come pre-installed. Container management is the qualified case: `docker` has limited availability.